**Q: I was told that once we offer EFS on a promptable product, we have to drop every account that isn't eligible. That would cost us a lot of business. Is it true?**

That's mistaken. The eligibility limit governs who gets Enterprise Frontier Safeguards (EFS), and it doesn't bar the rest from your Claude offering. For a promptable offering, EFS goes only to eligible end customers, the term for your own customers. The ones who aren't eligible can remain on the offering.

What differs is the handling: those other end customers are served with standard data retention and human review. The terms are described in [Covered models](https://support.claude.com/en/articles/15425695-covered-models).